The metrics-review skill from Anthropic's Product Management plugin gives Claude four questions to put to the user during data gathering. They cover the time period to review (last week, last month or last quarter), the metrics to focus on or whether to take in the full product metrics suite, any specific targets or goals to compare against, and any known events that might explain changes, such as launches, outages, marketing campaigns or seasonality.